**Finding end users by enforcement state**

Nadia develops a writing app on Claude Platform and keeps a profile record with Anthropic for each of her users. To find those in a given enforcement state, she fetches every record and sorts them herself.

The beta user profiles resource gained a filter for this. Version 2.17.0 of Anthropic's `ant` CLI, released on 2026-12-07, added a filter on enforcement status when listing. It also added the fields `enforcement_status`, `enforcement_actions`, `programs` and `policy_attestations`, plus eligibility list methods to list, retrieve and download.

The release reshaped the resource, which Nadia should account for when upgrading. The beta user profiles resource stopped sending a beta value by default and took on the same fields as the generally available resource, plus `policy_attestations`. It kept the enrollment URL method, so any step of hers that uses that method still has it.